The policy-monitor skill in Anthropic's privacy-legal plugin (anthropics/claude-for-legal) counts cookie consent banners and consent management platforms (CMPs) among the surfaces to compare with the privacy policy. It notes that a CMP promises specific cookie categories and purposes. Its example of a conflict is a policy that says "we use analytics cookies" alongside a CMP that offers "strictly necessary only." The skill states that EU data protection authorities (DPAs) and the FTC have both enforced against CMP misconfigurations.